**Q: I've built plenty of OAuth integrations. Which grant type does Claude use for linking a customer's billing?**

It's the authorization code flow with PKCE. That is what Claude Platform OAuth (beta) uses for Linked billing, where a customer's own Claude organization pays for the Claude usage in your product.

The pieces map onto what you already know. Your back end redirects the browser to the approval page on `auth.claude.com`, a user with the Admin or Billing role in the customer's organization approves your app, and the browser returns with a one-time code. Your back end trades that code for OAuth tokens. The exchange also returns the ID of the connection, the link between the customer's organization and your app.